Zero data retention eligibility and HIPAA eligibility are distinct statuses on Claude Platform, and one feature can have the first without the second. Requests to `/v1/messages` with `context_management` show this: they qualify for zero data retention (restrictions apply to Covered Models) and are not eligible for HIPAA. Those requests use context editing, the beta feature for selectively clearing tool results and thinking blocks from conversation history.